# Worked example: comparing the two certificates on one tunnel

Suppose a tunnel carries an older CA certificate and a newer one meant to replace it. The Anthropic Terraform provider's documentation says a tunnel holds at most two certificates that are not archived, which lets one replace the other without a gap. The provider (`anthropics/anthropic`, public beta) can read each certificate through its `anthropic_beta_tunnel_certificate` data source.

Each lookup needs two required strings: `tunnel_id`, the tunnel's `tnl_...` ID, and `certificate_id`, the certificate's `tcrt_...` ID. In this example both blocks use the same tunnel ID and different certificate IDs:

```hcl
data "anthropic_beta_tunnel_certificate" "old" {
  tunnel_id      = "tnl_..."
  certificate_id = "tcrt_..."
}

data "anthropic_beta_tunnel_certificate" "new" {
  tunnel_id      = "tnl_..."
  certificate_id = "tcrt_..."
}
```

The returned attributes answer four questions.

- **When was each one registered?** `created_at` gives the registration time as an RFC 3339 datetime string.
- **When does each one expire?** `expires_at` gives the expiry time in the same format, and a `null` value means the certificate does not expire.
- **Is each one still trusted?** A null `archived_at` means the certificate is still in the trusted set. An RFC 3339 value there is the time it was archived. If both certificates show null, the tunnel is at its limit of two unarchived certificates.
- **Which certificate is it?** `fingerprint` is the lowercase hex SHA-256 fingerprint of the certificate's DER encoding.